**Decision guide: does the Fourthwall plugin for Claude suit someone who wants to sell merch?**

*Is the goal custom apparel, merch or streetwear?* That is the stated purpose of Fourthwall's plugin. It appears in the Claude marketplace under the line "Make custom merch & streetwear" and lets people create such products with Fourthwall while staying inside Claude.

*Is the plan to sell rather than only to order?* The plugin covers that case too. Its listing says users can put their products on sale online or run a campaign with Fourthwall. Three selling tasks are named as possible without leaving the chat: managing promotions, tracking orders and seeing which products are selling.

*Who makes and delivers the goods?* Fourthwall says that it does. The listing assigns manufacturing, fulfillment and shipping to Fourthwall, along with customer support and sales tax. A seller who prefers not to run those operations is looking at a service that claims to take them on.

*What must be paid or stocked in advance?* The listing's wording is "No upfront costs, no inventory, no monthly fees." This is Fourthwall's own description of its terms.

*Which tools carry the ecommerce name?* Among the tools the plugin lists are five that share the prefix `ecommerce_`. One refers to promotions, `ecommerce_activate-promotion`, and one to design regions, `ecommerce_add-design-region`. Three mention drafts: `ecommerce_add-draft-colors`, `ecommerce_add-draft-sizes` and `ecommerce_apply-draft-to-product`.